A Team or Enterprise organization whose owners never made a choice will find, from December 10, 2026, that its users can use Claude in Claude Academy, even if the toggle read as off beforehand. That change is the default-on behavior of the Claude in Academy setting. It doesn't override an Owner or Primary Owner who already switched the setting on or off. It also skips two groups, which wait for an Owner or Primary Owner to enable it: K-12 organizations with FERPA protections, and organizations with customer-managed encryption keys (CMEK). HIPAA-ready organizations and those running Claude through their own cloud provider can't get the setting at all.